Two Claude Code plugin ids can point to the same folder on disk. That happens when they match after every `.` and `@` becomes `-`, or, on macOS and Windows, when capital letters are their only difference. Installing both would put one plugin's files in the other's folder, so Claude Code blocks the new one and leaves the installed plugin's files in place. The message is `"<plugin>" was not installed: it would share its folder with "<other>"`, or a variant with `would share its saved data with`.